A computer science lecturer is preparing a class on AI agents. Her slides list several Anthropic features side by side, and she expects a student to ask whether each rests on separate machinery or whether they share a base.

According to Anthropic's April 2026 article "Agent Harness Design: 3 Patterns for Harnessing Claude's Intelligence", they share one. Claude Code is grounded in two general tools: a bash tool, and a text editor tool for viewing, creating and editing files. Anthropic said it had seen Claude compose these general tools into patterns that solve different problems. Three examples it gave were Agent Skills, programmatic tool calling and the memory tool, all built from the bash and text editor tools.

She can redraw the slide with bash and the text editor at the bottom and those three features above them as compositions of the pair.